At 2:00 p.m., a firewall edit blocked outside access to the vault where a fantasy-football advice app stores its encryption key. The developer sent Claude a few test prompts, got normal answers, saw an empty inbox, and went to lunch. By 3:00 p.m. users were reporting errors.

Neither signal was reliable. The app's Claude Platform workspace uses a customer-managed key (CMEK), meaning Anthropic encrypts its data with a key held in the company's own key management service, a feature reached through Enterprise Frontier Safeguards (beta) or Enterprise Data Controls. When that service can't be reached, requests can keep succeeding for up to an hour before requests to the workspace fail. A passing test inside that window proves nothing about the key. Anthropic also tells no one about this event, so no email arrives. The fix is to restore access to the key management service.